**Onboarding note to a new solutions engineer: what to say about the Claude Messages API**

Welcome to the team. Developers will ask you two kinds of question about the Messages API, the Claude Platform interface that takes a list of messages and returns a model's reply: where it runs, and which data handling terms it is eligible for.

On the first, learn the count of seven platforms. The Claude API is one. AWS contributes three: Amazon Bedrock, Amazon Bedrock (bedrock-runtime) and Claude Platform on AWS. Google Cloud contributes two, since Claude Models on Google Cloud is either Anthropic managed or Google managed. Microsoft Foundry completes the list. You do not need seven answers, because all seven share one support entry: Available, for all models. When someone working with Microsoft asks whether Foundry has narrower support for this API, the answer is that Microsoft Foundry is a supported platform and lists all models as available, the same as the rest.

On the second, quote the wording closely, because the two statuses are not phrased alike. HIPAA, the US health information law, is marked "Eligible" and nothing more is added. If a developer's application requires HIPAA readiness, the Messages API is a valid thing to build on, since its endpoint `/v1/messages` holds that status. Zero data retention (ZDR) is marked "Eligible (restrictions apply to Covered Models)" and is described as covering standard API calls for generating Claude responses. Covered Models are the models subject to those restrictions. Mention them every time you mention ZDR, and keep them out of your description of the HIPAA status, which does not name them.